**Q: We've got a JavaScript app with an editable, spreadsheet-style table in it, and our code keeps referring to HotTable. If I add Handsontable Skills to Claude, which skill is supposed to handle my questions, and what sets it off?**

That would be the `handsontable` skill, one of the two in the Handsontable Skills plugin on the Claude marketplace. Its description says to use it whenever the user asks about Handsontable DataGrid, which is a JavaScript data grid with spreadsheet-like UX. The triggers it lists include mentions of "handsontable", "HotTable" and "data grid", so HotTable is one of the named cues. The plugin's other skill, `hyperformula`, is meant for the HyperFormula calculation engine instead.